A freelance engineer has been hired to pipe live Zoom meeting media into a client's analytics system. He has the Zoom plugin for Claude installed and wants to know which of its parts cover this job before he starts reading.

The plugin's Real-Time Media Streams use case, found in Anthropic's knowledge-work-plugins repository, lists two skills as needed. The first is **zoom-rtms**, marked as the primary skill because it holds the comprehensive documentation for Zoom RTMS (Realtime Media Streams), Zoom's WebSocket access to live meeting media. The second is **webhooks**, which covers receiving RTMS start/stop events. The pairing follows from how RTMS works: an app receives a webhook such as `meeting.rtms_started` before it connects to any WebSocket. The engineer therefore uses zoom-rtms for the streaming work and webhooks for the events that signal when a stream starts and stops.